**I switched from the SDK to the `ant` CLI for plugin uploads, figuring a command line tool fires once and reports what happened. Correct?**

No. The `ant` CLI resends failed requests by default, just as the SDK does, and it has no option to turn that off. You see only the last response, so an earlier attempt may have stored your Plugins API upload even when the final status normally means nothing was stored.

When the CLI ends on a `429`, or on a `409` with no `error_code`, find out whether the upload was stored before you run the command again. If you need one request per call, go back to the SDK and set `max_retries` (the name varies by language) to `0` on the uploading client.